**The project `id` in List projects**

`id` identifies each project returned by the Compliance API's `GET /v1/compliance/apps/projects`. The value is opaque, and more than one prefix is in use, including `claude_proj_` (as in `claude_proj_abc123`) and `chan_`. Compare identifiers as whole strings. To learn what kind of project an entry is, read the boolean `is_coordinated`, which is true for remote sessions and false for chats.